Claude Code sessions on the same machine deliver messages to a session through its inbox socket, and whatever arrives is subject to that session's inbound controls. A hook or Bash command that needs the socket's path finds it in its environment, exported by Claude Code when the socket is bound. The path belongs to the current session rather than to a parent. If messaging is on at startup, binding happens ahead of the first hook. The variable is `CLAUDE_CODE_MESSAGING_SOCKET` (v2.1.224 or later). It is meant to be read, since Claude Code assigns it and an `env` block in settings cannot.